`event_deltas` is the Python SDK's name for the `event_deltas[]` query parameter of Claude Managed Agents, which opts a stream connection into live previews. The brackets are dropped and the argument takes a list of event types:

```python
stream = client.beta.sessions.events.stream(
    session_id=session.id,
    event_deltas=["agent.message"],
)
```

This call opens the session-level stream through the beta namespace and asks for assistant text to be previewed as the model writes it. The setting covers only the connection that this call opens.